Can your own staff's Claude usage share an AWS account with customers who receive zero data retention (ZDR) on Amazon Bedrock? It shouldn't, and neither should requests from customers who aren't eligible for ZDR. Both belong in a separate account that stays out of the ZDR program, and they must be gone from the ZDR account ahead of enrollment. The reason is the reach of the opt-in, which extends ZDR to every request the account makes to the models in AWS's program.